**Custom connectors and security in Claude for M365**

Custom connectors can be used with the Claude for M365 add-ins (Claude for Excel, PowerPoint, Word, and Outlook), where a connector links an external tool to give Claude more context. They come with a warning: custom connectors can introduce security risks. Before enabling one, review the support article [Get started with custom connectors using remote MCP](https://support.claude.com/en/articles/11175166-get-started-with-custom-connectors-using-remote-mcp), which gives guidance on what to consider.